Letting an agent read two subdomains of a site without the rest takes two entries in Claude Managed Agents, since one subdomain covers neither its siblings nor its parent. Opening the whole site takes one entry, the bare domain `example.com`, which includes every subdomain, `www.` among them. A wildcard such as `*.example.com` is refused. These matching rules hold for `allowed_domains` and `blocked_domains` alike, on both `web_search` and `web_fetch`.

```json
{
  "type": "web_search",
  "name": "web_search",
  "enabled": true,
  "allowed_domains": ["docs.example.com", "api.example.com"]
}
```